A postdoc in an immunology lab has just been given a new research assistant tool and has no idea what it can reach. Before committing to a project, she wants a quick picture of what is hooked up and what kinds of analysis are on offer.

The bio-research plugin, published in Anthropic's GitHub repository anthropics/knowledge-work-plugins, includes a skill for this moment, named `start`. Its job is to set up a researcher's bio-research environment and explore the available tools. It is meant for three situations: first getting oriented with the plugin, checking which literature, drug-discovery or visualization MCP servers (the plugin's data sources and tools) are connected, and surveying the analysis skills before starting a new project. The postdoc fits all three, so `start` is the right place to begin, whether she uses the plugin with Cowork or installs it directly in Claude Code.